No organization prompt appears during a Claude sign-in as long as the requested scopes are `openid`, `email` and `profile`. With just `openid email`, the user is shown **Confirm your identity** followed by **Share your email address**. The screen that presents these lines is the approval page, reached through the authorization endpoint of Sign in with Claude, a feature in beta on Claude Platform.